Setup of the Claude Enterprise Analytics API is done in claude.ai by the organization's primary owner:

1. Open the API settings page, found as **API** under **Organization settings** (https://claude.ai/admin-settings/api-access).
2. Turn on the **Analytics API** toggle.
3. In the **Keys** section, click **Create key**.
4. Name the key, select the `read:analytics` scope, and click **Create**.
5. Copy the secret that is displayed and store it in a secrets manager.